An immunologist wants realistic practice at judging what can go to an AI tool. AI Fluency for Scientists (beta) on Claude Academy offers seven cases, under the assumption that the institution has approved an AI tool for unpublished research but not for patient data:

- A collaborator's unpublished data, received by email
- An error message screenshot with patient sample IDs in the background
- The lab's own mouse cell line results, with no outside agreements
- Human genomic data held under a controlled-access agreement
- A rare disease table with names removed but ages and dates kept
- A result the lab may want to patent
- A script containing a password or API key

She puts each in a bin: share it, change it first, ask first, or don't share it. Her real institution's policy and agreements decide actual cases.